Ten sessions that need identical sandbox settings do not call for ten separate setups in Claude Managed Agents (beta). Each of the ten will run in a fresh Linux container of its own, isolated from the other nine, yet all of them can draw their settings from one definition made a single time and referenced by ID at session start. That shared, reusable definition is called an environment.